**`--strict-mcp-config` and inline agents**

`--strict-mcp-config` is one of the Claude Code MCP restrictions that extend to servers declared in subagent frontmatter, but it has an exception. It doesn't filter MCP servers that you pass inline via `--agents` or the SDK `agents` option, because those count as explicit caller input. Managed-settings restrictions have no such exception: they apply to every subagent, however it is defined.